Noor, an event planner, asked Claude in a Slack channel to gather venue quotes from her email and allowed it to proceed. A moment later she realized she had named the wrong event and wanted the work halted. She asked a teammate to cancel it, and the teammate couldn't find any button.

Only Noor has that control. When a Claude Tag task uses personal connectors, the tools connected on a member's own claude.ai account, Claude posts a message in the task's thread saying it's going to use those connectors. Under that message is a **Stop** button, and only the member whose connectors are in use can see it. Noor opens the thread where she made the request, finds that message and selects **Stop** to end the task that is using her connectors.